On deadline, a trade journalist covering wireless carriers needs an executive's own words about what an AI model does for the business, with the correct name and title attached. Anthropic's December 17, 2026 article "How T-Mobile uses Claude to reimagine the customer experience" quoted Jeff Simon, Executive Vice President and Chief Information Officer at T-Mobile. He said: "One of the most exciting ways that we're using Claude is to deliver new value propositions to our customers faster and easier than ever before." The remark accompanied the article's account of T-Mix, a T-Mobile offering launched nationwide on November 5 that lets customers personalize wireless plans and choose benefits, and that the company built in a few months with Claude's help. The journalist should attribute the statement to Simon and note that Anthropic published it.